Claude Opus 5.5, Claude Opus 5, Claude Opus 4.8, Claude Sonnet 5.5, Claude Sonnet 5 and Claude Haiku 5.5 each support Resumable Messages on four cloud offerings: Amazon Bedrock, Amazon Bedrock (bedrock-runtime), Claude Platform on AWS and Microsoft Foundry (hosted on Azure). Resumable Messages are the Messages API beta that continues a paused turn with a resumption token. Neither Bedrock offering has it in AWS GovCloud, and on bedrock-runtime it works through InvokeModel and not Converse.